Reproducibility is the purpose of an eight-section markdown write-up intended for every non-trivial analysis. In order, its sections are Question, Data Sources, Definitions, Methodology, Assumptions and Limitations, Key Findings, SQL Queries and Caveats. This analysis documentation template comes from the `/validate-data` skill in Anthropic's Data Analyst plugin, where it is part of the skill's documentation standards for reproducibility.